A developer named Tomás has an MCP server that summarizes support tickets. During a call it asks the client to write the summary, then asks the user which categories apply. He wants to read exactly what his server sends and type both replies by hand.

The MCP Inspector TUI, the terminal interface started with `--tui`, handles both requests. The first is a sampling request (`sampling/createMessage`). Its dialog shows the messages, the system prompt and the token budget above a response form with fields for text, model and stop reason. Submitting that form approves the request.

The second is a form elicitation, in which the server requests input that follows a schema. The TUI renders the schema with the same form it uses for a tool, multi-select fields included, so Tomás can toggle several categories. Submitting this form accepts the elicitation.